Claude Desktop on third-party (3P), the deployment mode of Claude Desktop that sends inference through a provider the organization configures, has three capabilities that Claude Enterprise lacks. It connects to the organization's cloud provider for inference, it offers data residency in multiple regions, and it stores conversation history on the device. Claude Enterprise supports none of the three.